Did Anthropic accept our credential? A developer at a recycling plant, wiring up a weighbridge reporting server, has been restarting pods and asking coworkers whether anything changed in claude.ai.

The answer is already in a log. In a Claude Enterprise MCP tunnel on Kubernetes, the `tunnel-client` container writes `relay authenticated` once Anthropic has accepted the connect token, the credential held in the `tunnel-connect` Secret. This command, run in bash or zsh, searches the gateway pods for it:

```bash
kubectl -n mcp-tunnel logs -l app.kubernetes.io/component=gateway -c tunnel-client --prefix --tail=-1 |
  grep -E "relay authenticated|at capacity"
```

The matching lines should list the plant's route names. The pattern also catches `at capacity`, which should not appear at all. An accepted token settles only that question: the domain and certificate are proven by a tool call.